**Q: I'm new to wealth management, so forgive me, but I pictured financial advisors spending most of the day talking with clients. What problem is Nevis trying to solve?**

The picture in Anthropic's case study on Nevis, an AI platform for wealth management, is quite different. It cites an estimate that financial advisors spend up to 80% of their time on administrative work. Client data is scattered across multiple siloed, outdated technology systems, so advisors spend hundreds of hours pulling data from one platform to another, managing CRM (customer relationship management) entries, drafting follow-up emails and documenting meeting notes. The case study says this slows advisors down, limits firm growth and restricts access to expert financial advice for millions of families. Nevis aims to automate that administrative work.